**Fresh project, empty `composer.json`. What do I run so that Claude calls work, streaming included?**

Run this one command:

```bash
composer require "anthropic-ai/sdk" "guzzlehttp/guzzle:^7"
```

It installs the Anthropic PHP SDK (`anthropic-ai/sdk`) along with Guzzle 7. The SDK performs HTTP through PSR-18, a standard interface for PHP HTTP clients, and it automatically discovers any PSR-18 client that is installed. You therefore don't have to wire Guzzle in yourself. Guzzle is the recommended choice because the SDK configures it for streaming with no additional setup. The project must run on PHP 8.1.0 or higher.